**Which headers a skill version lookup accepts**

Two string-valued headers and one array-valued header can accompany a request that retrieves a skill version from the Claude API, and none of them is marked as required. The strings are `anthropic-version` and `anthropic-workspace-id`, while the array, made up of AnthropicBeta values, is `anthropic-beta`. These are the header parameters listed for the beta Skills API endpoint named Get Skill Version, reached at `GET /v1/skills/{skill_id}/versions/{version}`.